A production supervisor wants the morning numbers to show what a stopped line costs in money. Having given the labor and burden rates, he assumes setup will work that hourly figure out by itself.

It will not. In Step 10 of its `onboarding` skill, the Claude for Manufacturing plugin tells Claude to ask explicitly for downtime cost per hour and never to compute it during setup. The figure is derived from the other rates and gets the same handling, but the plant has to supply it. The skill explains why the question can't be skipped: without this rate, the morning report prices scrap only, "permanently, and quietly." If nobody at the plant knows the value yet, it is recorded as a marked placeholder with its assumption and goes on the gaps list, the setup's report of what is still missing.